**Q: Session finished. How do I get the files my Claude Managed Agents agent produced?**

Use the Files API in two steps. List the session's outputs by filtering on the session ID with `scope_id`, then download each file's content by its ID:

```
/v1/files?scope_id=<session_id>
anthropic-beta: managed-agents-2026-04-01

/v1/files/:id/content
```

The header on the listing call matters. The Files API is out of beta, but the `scope_id` filter is the one part of it that still needs the `managed-agents-2026-04-01` header. Files a Claude Managed Agents session produced are scoped to that session and are deleted with it, so download what you want to keep before deleting the session.